**Whose working time is Claude Sonnet 5.6 estimating?**

Usually its own. Given a task, Claude Sonnet 5.6 tends to estimate duration as if it were doing the job itself. A project lead who wants a schedule for human staff should ask for a timeline outright and name the people doing the work, since plans from this model might omit timelines and waiting periods like a rollout's. This behavior goes with a note on writing speed that the API places in the system prompt, which the model might also repeat or refer to.